`compaction_signature_invalid` and `compaction_content_mismatch` are 400 error codes from Claude API on-demand compaction (beta `compact-2026-09-04`). They mean the `compaction` block's `signature` or `content` was changed after the API returned it. Adding fields the API didn't return, such as `citations: null`, fails too, with a 400 validation error like this:

```text
messages.0.content.0.compaction.citations: Extra inputs are not permitted
```

All of these have the same fix: send the block exactly as returned, including its `signature`.